**Our scheduled agent is misbehaving right now. What do I do?**

**Answer:** For an agent on Claude Managed Agents (beta), work through these steps:

1. Send the `user.interrupt` event by itself.
2. Pause the deployment so that no new scheduled run starts, or archive it to end the schedule for good.
3. Rotate any key that might be exposed, at the service that issued it.
4. If workflow runs are open, send a `user.message` asking the agent to stop them, since an interrupt ends no run.
5. Wait until the session is `idle`, because a running session cannot be archived or deleted.
6. Archive the session to retain its history, and delete it once the history is no longer needed.

None of this undoes what the agent already did or sent.